Rule R2 in the social studies reference of Anthropic's `k12-lesson-differentiation` skill includes a requirement that engagement be preserved at the Below tier, the version for students below proficiency level. Claude is told not to assign rich primary sources or compelling essential questions to the At and Above tiers while the Below tier gets worksheet drills. All tiers engage the same essential question and source context.